# Questions and Answers: What a Zoom Mail Integration Can Do

These answers draw on the Zoom Mail reference in the partner-built Zoom plugin for Claude, part of Anthropic's knowledge-work-plugins GitHub repository.

**What kinds of mail plugins does the reference suggest?**
It lists five use cases for apps built with the Zoom Apps SDK that run in the Zoom Mail tab. They are inserting pre-built email templates, managing dynamic signatures, auto-inserting Zoom meeting links, pulling CRM contact info into emails, and translating email content.

**How does a plugin put text into an email being written?**
It calls `insertContentToMailActiveEditor` on the SDK object, passing an `html` string that goes into the active composer. Tiptap HTML specifications apply to that markup.

```javascript
let sdk = window.zoomSdk;
// after sdk.config() has run
await sdk.insertContentToMailActiveEditor({
  html: '<p>This content will be inserted into the email body.</p>'
});
```

**Can the Zoom Mail REST API do more than send messages?**
Yes. POST `/emails/mailboxes/{email}/messages` creates or adds a message to a mailbox, POST `/emails/mailboxes/{email}/drafts` makes a draft, and POST `/emails/mailboxes/{email}/labels` makes a label. GET `/emails/mailboxes/me/profile` returns the mailbox profile, which includes an `email` field.

**Which OAuth scopes does Zoom Mail integration use?**
There are four. An app reads mailbox data with `mail:read` and sends emails or creates drafts with `mail:write`. Admin read access is granted by `mail:read:admin`, and admin write access by `mail:write:admin`.